**When Claude Code or its cost figures behave differently**

If a Claude Code feature, including the way costs are reported, seems to work differently than before, an update may be the reason, since updates arrive regularly. Account billing questions should be taken to Anthropic support. To find out which release is currently installed, run this command:

```bash
claude --version
```